# Questions and Answers for Someone Considering Claude Cowork

**Who can use Claude Cowork, and where does a newcomer start?**
It is available to all Claude users. Anthropic's "Introduction to Claude Cowork" course is offered as a way to get started.

**Why does it exist alongside Claude Code?**
For some people the terminal remained a slightly intimidating place. Anthropic built Cowork so that the agentic capabilities of Claude Code would be available in the same chat interface people already used with Claude.

**Which one do software developers use?**
According to Anthropic, Claude Code is most often used by developers for the central parts of their role, namely building, debugging and shipping code, and they are much more likely to write code there than in Cowork. What they do in Cowork is the connective, communications-focused work found around every role, software engineering included.

**What do people in other professions use it for?**
Anthropic said its May 2026 sample suggested that people assemble and structure information in Cowork so they can act on their expertise. Its examples were hypothetical: a team lead producing a slide deck to explain a difficult decision, a lawyer delegating document formatting and filing, and a hiring manager scheduling meetings and synthesizing interview feedback.

**Did analysts read sessions to produce that study?**
No individual session was read by a human analyst. Anthropic used a privacy-preserving analysis tool that keeps all user information anonymous, and it worked solely with aggregate statistics at the category level.

**How settled are the findings?**
Anthropic described them as a single snapshot, noting that Cowork was still new and its uses were evolving quickly. The stated goal was a reference point for people integrating AI products into daily work, and Anthropic planned further data releases as usage grows and shifts.